**Decision guide: picking a Zoom Virtual Agent scenario, and the two that reach other systems**

The virtual-agent skill of the partner-built Zoom plugin, found in the anthropics/knowledge-work-plugins GitHub repository, describes five high-level Zoom Virtual Agent scenarios. Match your goal to one of them:

- If visitors should meet the bot on a website, look at *website campaign entry*.
- If the bot belongs in an Android or iOS app, look at the *native mobile wrapper*.
- If customers must be passed from the bot to live support, look at *bot-to-agent escalation*.
- If you need rules for where links open, look at *URL navigation governance*.
- If knowledge-base content has to stay current, look at the *knowledge-base sync pipeline*.

Two of the five exchange data with systems outside the chat, and they raise further questions.

**Does a conversation need to reach a live agent?** The skill's escalation advice has three parts. Listen for the `support_handoff` payload. Save that payload to a backend so it can enrich a CRM (customer relationship management) record or a ticket. Then route the customer into the live support workflow.

**Where does the knowledge-base content live?** For documentation that a crawler can reach, the skill recommends web sync. For content in an external CMS (content management system), it recommends a custom API connector that performs pull/push synchronization.

**When should the sync run again?** The skill ties this to publishing: re-run the sync on the content release cadence.